After an application sends Claude a question along with instructions for getting extra data, Claude may examine the question and conclude that it cannot answer without more information. It then spells out which data it wants, such as weather data for one particular location. This moment, when Claude asks the application for specific data, is the tool request step in Claude's tool use flow.